`inference.thinking_binding` starts on (`true`) for a self-hosted Claude Managed Agents server, except with the `gateway` provider, where it starts off (`false`). The setting sends the `thinking.block_binding` field and the `thinking-binding-controls-2026-08-01` beta, and it applies to `anthropic`, `bedrock`, and `gateway` with `format: anthropic-messages`. Enable it for a model gateway that forwards the field and the beta. Disable it when turns fail because the provider or gateway refuses one of them. Some refusals leave the turn intact, since the server resends the call without both.